Ingrid, an IT administrator, is tidying up a shared lab machine. Last week she removed the Claude Code extension from VS Code, and today it is back in the editor. She suspects some of its files never left either.

Both observations fit how the Claude Code VS Code extension behaves. Choosing **Uninstall** for **Claude Code** in VS Code's Extensions view removes the extension, but it leaves data behind, and the Claude Code CLI, the `claude` command-line tool, can reinstall it. A thorough removal therefore has two optional follow-ups after uninstalling: Ingrid can remove the leftover data, and she can keep the CLI from reinstalling the extension. If she only needed it switched off for a while, **Disable** in the same view would do that and keep the extension installed.